**`shared.anchor_task`**

`shared.anchor_task` is a key in `differentiation.json`, the file written by the `k12-lesson-differentiation` skill in the anthropics/k12-teacher-skills repository. For a social studies lesson, the key holds the lesson's essential question, also called its compelling question:

```
shared.anchor_task: the essential/compelling question
```

The skill adapts one lesson into below, at and above proficiency-level versions, and its social studies plan template describes the essential question as preserved across those tiers.